**Briefing: Anthropic's webinar "Measuring AI Fluency at Your Organization"**

*When.* Anthropic scheduled the webinar "Measuring AI Fluency at Your Organization" for October 13, 2026, from 12:00 to 12:45 PM PT, a slot of 45 minutes.

*Who.* The session was billed as a practical look at measurement from Kristen Swanson, Head of AI Fluency at Anthropic. Shannon McNeil and Brittney Pelfrey, both of Customer Success at Anthropic, were listed alongside her as featured speakers.

*The situation it addresses.* An organization has rolled out AI, and leadership now wants to know whether it is working. Anthropic's description of the event says that seat counts and logins "don't tell you whether your people are actually getting good at it." The webinar's subject, AI Fluency, concerns that question of skill, and its premise is that usage numbers alone do not capture it.

*What was promised.* Swanson's look at measuring AI Fluency across an organization was advertised as covering three things:

- what to look at beyond usage
- how to collect it without a huge lift
- what good looks like

*The framework.* Anthropic's event listing names what it calls a simple framework for measuring AI Fluency. The framework has three parts, given in this order: mindsets, access, and task success.